**Counting the Claude calls in a keyword-based retrieval flow**

Sketching a shopping assistant on a whiteboard, team lead Ravi has drawn a single box for Claude at the very end, after the database lookup. A teammate suggests following the Claude Cookbook's Pinecone tutorial and asks where Claude fits.

That tutorial on retrieval-augmented generation (RAG), published February 18, 2024 and written in Python for claude-2.1, calls Claude twice. The first call turns the user's question into search keywords. Those keywords are embedded with Voyage AI's voyage-2 model and searched in the Pinecone index. The second call answers the original question from the product descriptions that the keywords retrieved:

```python
keyword_json = "{" + get_completion(create_keyword_prompt(USER_QUESTION))
# parse keywords, embed them, query Pinecone, fill results_list
answer = get_completion(create_answer_prompt(results_list, USER_QUESTION))
```

`get_completion` is the helper that sends a prompt to claude-2.1, and the two `create_..._prompt` helpers build the prompts. Ravi's diagram needs one Claude box before retrieval and another after it.